**Why a configured bucket shows `null` details**

Until a region confirms a customer-owned Cloud Storage bucket for Claude on Google Cloud's Agent Platform, three of the bucket's fields stay `null`: `location`, `project_id` and `kms_key_name`. A `null` in `kms_key_name` has a second possible cause, which is that the bucket has no default Cloud KMS key. The other two fields, `bucket_name` and `project_number`, are plain strings. In the Claude API's beta Google-managed project data controls, these objects are keyed by region code, with bucketless regions omitted, in the `buckets` map of an enabled `storage` control.